Two sisters compare notes over dinner. Priya runs a design studio that pays for Claude's Team plan, and she hands Claude jobs from her phone without having set anything up. Anjali works at a large company on Claude's Enterprise plan and wonders why she can't assume the same thing works for her.

The difference comes down to plan. Anthropic's Claude product overview page says that assigning tasks from a phone, with Claude continuing to work in the cloud even when the laptop is closed, is available automatically on the Pro, Max, Ultra and Team plans. Enterprise plans can opt in. Priya's Team plan is on the automatic list, as an individual's Pro, Max or Ultra plan would be. Anjali's access depends on whether her company's Enterprise plan has opted in.